`quickEntryDefaultShortcut` is a managed-configuration key for Claude Desktop on third-party (3P) deployments. It is a string, available since version 3.1623.0, and the app labels it "Default Quick Entry shortcut". The key sets the shortcut that opens Quick Entry, for example Ctrl+Alt+K. It reaches only users who have not picked a shortcut of their own in Settings. When the key is unset, the built-in shortcut stays in place: a double tap of Option on macOS, and `Ctrl+Alt+Space` on other platforms.

```json
{ "quickEntryDefaultShortcut": "Ctrl+Alt+K" }
```